**Which Slack tools does channel-digest call, and how many messages does it read?**

Two tools are used per channel for finding and reading. In the partner-built Slack plugin in the anthropics/knowledge-work-plugins repository, the channel-digest command tells Claude to handle each named channel in this order:

1. Call `slack_search_channels` to find the channel ID that matches the name.
2. Call `slack_read_channel` to read the channel's recent messages.

The read step uses a limit of 50 messages per channel, and the command gives the reason as "to keep things manageable." That limit applies to each channel separately, so every channel in the list gets its own read of up to 50 recent messages before Claude summarizes it.